**Customer data and AI tools: covered in "AI Fluency for small businesses"?**

Yes. This Claude Academy course applies the Delegation-Diligence loop to working with customer data. That loop combines Delegation and Diligence, two of the four competencies in the 4D Framework (the other two are Description and Discernment), and it has one lesson of its own. Learners practice data hygiene and privacy safeguards for the times when they share sensitive business information with AI tools, with the aim of handling data responsibly on the kinds of tasks they face every day.